At a startup accelerator, an operations manager keeps a spreadsheet of add-ons that the resident founders might use with Claude. One column records every action each add-on exposes, and he needs the exact names for the software coupon one.

That plugin is Dealpuffin, described in the Claude marketplace as a SaaS coupon marketplace for early adopters. Its listing shows 14 tools:

- `connect_coupon_provider`
- `connect_proof_point`
- `create_review`
- `get_product`
- `list_categories`
- `list_my_coupons`
- `list_wishes`
- `publish_coupon`
- `reveal_offer`
- `search_offers`
- `submit_feedback`
- `submit_product`
- `update_product`
- `update_proof_config`

He can copy these names into his column as written. For context, the listing says Dealpuffin helps Claude find and claim real SaaS promo codes and helps founders list products, sync billing coupons, publish deals, attach verified proof points and manage reviews, all through the Dealpuffin skill and remote MCP (Model Context Protocol).